**Q: I'd rather not hard-code collector credentials in `otlpHeaders`. What else can authenticate Claude Desktop's telemetry exports?**

Claude Desktop v1.30096.1 (2026-08-13) added two alternatives to static `otlpHeaders` for third-party (3P) deployments.

- Set `otlpAuthMode` to `inference-credential` to reuse the signed-in user's inference token for telemetry exports.
- Point `otlpHeadersHelper` at an executable that prints the collector headers as JSON.

The first option borrows a credential that the user already has, and the second lets your own program supply the headers. Write the `otlpAuthMode` value exactly as `inference-credential`, with the hyphen. The similar-looking `inferenceCredential` is a different value used for plugin marketplaces.